**Reporting a bash command that ran too long**

Suppose Claude requested a shell command through the bash tool and the application gave up on it after 30 seconds. The application continues the Claude API conversation with a `user` message explaining the timeout:

```json
{"role": "user", "content": [{"type": "tool_result", "tool_use_id": "toolu_01A09q90qw90lq917835lq9", "content": "Error: command did not finish within 30 seconds", "is_error": true}]}
```

The ID points back to Claude's command request, and the string says what went wrong. A block of this form, with `"type": "tool_result"` and `"is_error": true`, is an error tool result.